A teacher working anywhere from pre-kindergarten through grade 12 who wants a structured course on AI fluency can find a ten-lesson option on Claude Academy. The lessons run from an introduction to the AI Fluency framework, through how AI works and how to use it responsibly, to a closing lesson called "Closure and enrichment". The title to look for among the Claude Academy courses is "AI Fluency for pK–12 Educators", and its total lesson count is 10.